A README, a TESTING guide, known limitations with upstream issue drafts, and a structured closing summary are among the documents produced as final documentation for a newly built extension for VillageSQL, which is MySQL with extensions. Generating them is one of the jobs handled by the workflow of `vsql-extension-builder`, the extension-building skill in the VillageSQL Skills plugin for Claude.